**Issuer is configured on our self-hosted Claude Managed Agents server. How do I make an agent actually send its identity token to an MCP server?**

Add an `auth` field of type `agent_token` to that server's entry in the agent's `mcp_servers` list, and name the receiver's audience:

```yaml
mcp_servers:
  - type: url
    name: tickets
    url: https://mcp-gateway.example.com/tickets
    auth:
      type: agent_token
      audience: https://mcp-gateway.example.com
```

From then on, the server signs a fresh token, a short-lived JWT naming the agent, every time it lists tools or calls a tool on that MCP server. The token travels as `Authorization: Bearer <token>` and takes the place of a vault credential. Get the receiver accepting this agent's tokens before you add the field, since the agent's calls can fail otherwise.